**Do I put an Anthropic AWS account ARN in `Principal` for my CMEK key on Claude Platform on AWS? I was going to email and ask for it.**

There's no need to ask. The key policy for a customer-managed encryption key (CMEK) on Claude Platform on AWS grants access to an AWS service principal, written with the `Service` key:

```json
"Principal": {
  "Service": "aws-external-anthropic.amazonaws.com"
}
```

Asking over email is also the wrong channel. Never use a principal name that reaches you by email or chat. The only name that belongs in the policy is the one Anthropic publishes in its documentation, `aws-external-anthropic.amazonaws.com`.